**Building customer personas with Claude**

Claude can build customer personas from a team's research data, including interviews, surveys, support tickets and sales call notes. A persona is a profile of one customer type, with its demographics, goals and pain points. Claude analyzes all of the material simultaneously, so it spots behavioral trends across hundreds of data points that a person reviewing files one by one would miss. The personas it produces rest on how customers actually use the product, not on the team's assumptions about who those customers are.